The Claude Security plugin is a Claude Code plugin that runs a multi-agent vulnerability scan of your codebase inside a Claude Code session. In its default behavior on a whole-repository scan, Claude agents work in stages: they map the architecture, hunt for vulnerabilities, and independently review every finding. Only after that review is the report written. Point the plugin only at code that you own or have permission to test.